**What a database connection for Claude reaches**

Before his engineers add anything new to Claude, Tomasz, an engineering manager at an online bookshop, writes a short note on what it covers. This week the request is to link Claude with the company's PlanetScale account, and he needs to know which parts of that account come within reach.

The Claude marketplace listing for the PlanetScale connector names five things: a user's PlanetScale organizations, databases, branches, schema, and Insights data. Several of the connector's tools carry matching names, such as `planetscale_get_organization`, `planetscale_get_database`, `planetscale_get_branch`, `planetscale_get_branch_schema` and `planetscale_get_insights`.

Tomasz can therefore put those five items in his note as the stated scope. He can check them against the description and tool list at claude.com/marketplace/plugins/planetscale-connector, which is also where the "Add to Claude" link is.